**Comparison: Public Corpus and Private Documents in Bigdata.com**

A person using Bigdata.com in Claude can search two kinds of material: the public corpus that Bigdata.com provides and their own private documents. Its Claude marketplace listing describes both.

**Where the material comes from.** The public side is licensed, cited content that the listing says spans 25+ years. The private side consists of the user's own documents.

**What it contains.** For the public corpus, the listing gives an inventory. It counts 300+ premium news sources, with Benzinga and MT Newswires among them. It includes filings of the 10-K, 10-Q and 8-K types along with filings from 50+ countries, and it adds earnings call transcripts, broker research, sentiment signals and 30+ years of fundamentals. The private side holds whatever documents the user brings.

**How it is searched and cited.** Here the two meet. Private documents are searched alongside the public corpus, and the listing says they are "cited the same way."

**What the user has to supply.** According to the listing, a question about a company is enough to get the filings, transcripts and estimates that matter. These arrive ranked and cited, collapsed into one answer, so the user does not have to read every 10-K. Ticker lookups are not needed either, because entity resolution in Bigdata.com maps names and tickers automatically.